**I use `eu.anthropic.claude-sonnet-5-5` on Bedrock. Surely I can just change it to 5-6 and keep the `eu` part?**

Claude Sonnet 5.6 doesn't take `eu`. On Amazon Bedrock's `bedrock-runtime` endpoint, the prefix of an inference profile ID sets where AWS routes the request, and these five models take only `global` and `us`:

- Claude Opus 5.6: `anthropic.claude-opus-5-6`
- Claude Sonnet 5.6: `anthropic.claude-sonnet-5-6`
- Claude Fable 5.1: `anthropic.claude-fable-5-1`
- Claude Mythos 5.1 (limited availability): `anthropic.claude-mythos-5-1`
- Claude Fable 5: `anthropic.claude-fable-5`

Use `global.anthropic.claude-sonnet-5-6` or `us.anthropic.claude-sonnet-5-6`. The deprecated Claude Opus 4.1 (`anthropic.claude-opus-4-1-20250805-v1:0`) is narrower still and takes only `us`. AWS adds prefixes over a model's life, so check its Anthropic model cards for additions.